**Our cloud engineer finished the IAM steps from Anthropic's Verification Portal. Is the AWS account linked now?**

Not yet, unless the portal already says so. Linking an AWS account or Google Cloud project for Claude user profiles has a step after the IAM work. An admin or owner of your Anthropic organization starts the link, and someone who can manage IAM in the account or project follows the instructions that the portal provides. Then the person who started the link has to return to the portal and complete the verification, where the portal might ask what the account or project is used for. Have that person go back in. The link is complete when the portal shows the account or project as **Linked**.